`sendMessageWithFields` is the helper for key-value data in the chatbot example of the Zoom plugin, a partner-built Claude plugin in anthropics/knowledge-work-plugins. It takes `title` and `fields` from its options, puts the title in the message's `head`, and builds a body element of `type: 'fields'` whose `items` each hold a `key` and a `value`.

```javascript
{
  head: {
    text: title
  },
  body: [
    {
      type: 'fields',
      items: fields.map(field => ({
        key: field.key,
        value: field.value
      }))
    }
  ]
}
```